A graduate student wants to reread a conversation from last term. He had messaged Claude from his phone on the bus, asking it to work on thesis material on his computer at home, and he expected those exchanges to have been transferred somewhere new by now.

Those conversations are Dispatch chats. Dispatch was a limited beta feature, associated with Claude Cowork, for messaging Claude from a phone while it worked on the user's computer, and it is now retired. Retirement doesn't relocate the chats: they move only when their owner chooses to move them. Dispatch memory follows the same rule.

To keep his thesis conversations, the student should follow the Claude support article titled "What happened to Dispatch in Claude Cowork," found at https://support.claude.com/en/articles/13947068, which describes how to keep Dispatch chats.